**Wrong organization type versus API not enabled**

Two access problems look different in the Plugins API, which serves Claude Enterprise organizations only. If the API is not enabled for your organization, its endpoints seem not to exist and answer `404`, the same status as a missing resource. If your organization is of another type, the error says `this endpoint is not supported for this organization type`. That one shares a status with invalid input, unrecognized query parameters, and operations that do not apply to the given plugin or marketplace: `400`.